**Q: Veteran math teacher here, and I'm skeptical of AI-written problems. How does MagicSchool handle math practice, and do they trust Claude's accuracy?**

MagicSchool has a spiral review tool that uses Claude to generate math problems, which Anthropic's case study describes as pedagogically sound and intellectually stimulating. On accuracy, founder Adeel Khan said, "Claude is almost always accurate for K-12 math, and creates the types of problems teachers actually want to use with students." His wording is "almost always," and the claim covers K-12 math specifically. It is Khan's assessment, and the case study does not say which Claude model version powers the tool. The case study cites spiral review as an example of how MagicSchool helps teachers reclaim nights and weekends once consumed by background tasks.